**Auditing connectors, including ones nobody on the team added**

A connector audit in Claude Enterprise may surface entries that no administrator set up, since connectors added by Anthropic are listed too. For each connector you can read its on or off state, its restricted tools and who added it. The list comes from `GET /v1/organizations/connectors`, and one record from `GET /v1/organizations/connectors/{connector_id}` using the connector's `id`. Authenticate with a Compliance Access Key holding `read:compliance_org_data`, with the Compliance API on, and send `anthropic-beta: ce-connectors-2026-09-16`. This Connectors API beta excludes organizations with HIPAA readiness enabled.